**Mapping service tiers to real settings**

A translation marketplace for indie game studios sells four tiers, from a rough draft of menu text up to a painstaking pass over story dialogue. The C# developer had been simulating the tiers with prompt phrases like "be quick" and "be very careful" and wants a proper request setting for each.

Effort is that setting. The Claude C# SDK offers these levels:

- `Effort.Low`
- `Effort.Medium`
- `Effort.High`
- `Effort.Max`

Each tier can map to one value. The value belongs inside `OutputConfig`, since effort is not a top-level request property:

```csharp
// Rough draft tier
OutputConfig = new OutputConfig { Effort = Effort.Low },

// Top tier
OutputConfig = new OutputConfig { Effort = Effort.Max },
```

For cost-quality control, any of these can be combined with `Thinking = new ThinkingConfigAdaptive()` on the same request.